**I'm new to publishing connectors. I think Anthropic's dashboard can show whether people use mine in Claude Code versus Cowork. Is that correct?**

That is correct. The observability dashboard for connectors published in Claude's directory breaks down usage by product. It compares tool calls across Claude, Claude Code, Cowork and more, so that a connector owner can understand where users are engaging. The measure being compared is tool calls, so the view shows how much your connector's tools are called from each product. Anthropic announced the dashboard on June 8, 2026, as a public beta. Alongside the product breakdown, it also tracks adoption and helps diagnose errors and latency.